Some latency changes on the Claude API improve the worst case while the median (p50) and the 90th percentile (p90) rarely shift. A team that adds a task timeout well clear of normal task durations should expect this pattern and evaluate the change by its slowest outcomes. The same applies to a call cap or `max_tokens` set above what healthy tasks need, since all three are stops, limits that the code or the API enforces.